**Before I add Pagespool's Graph Maker to Claude, I want to check something. It has two parts, and one of them connects to a Pagespool address, correct?**

Correct. The Claude marketplace listing for the Graph Maker plugin shows two items under "What's included". One is Pagespool for Chart.js, and the listing says that it connects to `api.pagespool.com`. The other is `graph-maker`, which is described as being for use when someone has numbers and wants to see them as a graph or a chart. Pagespool for Chart.js is the component listed with the connection.